**What release 0.1.22 changed on the user message type**

Release 0.1.22 of the Python Claude Agent SDK extended the response type that represents user messages, `UserMessage`, by one field. The same type had gained a `uuid` field earlier, in release 0.1.17. A developer looking for the 0.1.22 addition on a `UserMessage` object will find it under the name `tool_use_result`.